**No client secret in my pod. How does `client_credentials` work on AKS without one?**

The Kubernetes-projected token serves as the credential. With Entra Workload Identity, you POST form data to your tenant's Entra token endpoint and pass the contents of the file at `AZURE_FEDERATED_TOKEN_FILE` as `client_assertion`. In Python:

```python
import os
from pathlib import Path

import requests

tenant = os.environ["AZURE_TENANT_ID"]
response = requests.post(
    f"https://login.microsoftonline.com/{tenant}/oauth2/v2.0/token",
    data={
        "client_id": os.environ["AZURE_CLIENT_ID"],
        "grant_type": "client_credentials",
        "scope": "api://<APP_ID>/.default",
        "client_assertion_type": "urn:ietf:params:oauth:client-assertion-type:jwt-bearer",
        "client_assertion": Path(os.environ["AZURE_FEDERATED_TOKEN_FILE"]).read_text(),
    },
    timeout=5,
)
response.raise_for_status()
entra_token = response.json()["access_token"]
```

`<APP_ID>` is the client ID of the app registration representing the Claude API audience, and `AZURE_CLIENT_ID` is the managed identity's client ID. The `access_token` in the JSON reply is the Entra token that gets exchanged with Anthropic.